**We're adding a second SPIFFE trust domain in Idira Secure Workload Access for a new business unit. Can its workloads reuse the federation issuer we already have in the Claude Console?**

No, register a new one. In Secure Workload Access (SWA), every trust domain has its own issuer URL and signs its JWT-SVIDs, the short-lived tokens that carry a workload's SPIFFE ID, with its own keys. Workload Identity Federation (WIF) for the Claude API therefore needs one federation issuer per trust domain: two domains mean two issuers, three mean three.

To get the new domain's issuer URL, request that trust domain from the Secrets Manager API, read `jwt.discovery_endpoints.oidc_discovery_url`, and strip `/.well-known/openid-configuration` from the end.